Turning off Claude Opus 5 for a whole organization is something admins can do on the Enterprise plan, where any model can be switched off organization-wide. The change affects Claude Tag, the Claude app in Slack. For as long as Claude Opus 5 is off, Claude declines channel tasks that need someone's personal connectors (connectors on that person's own claude.ai account) and replies that the organization has turned off Claude Opus 5. Other work in the Slack channel continues.